`web_fetch_20260309` is the version of the web fetch tool, in Claude Platform's beta Messages API (POST `/v1/messages`), that comes with a `use_cache` parameter for bypassing cached content. The parameter is also accepted by `web_fetch_20260318`. Setting it to `false` is meant only for cases where the user explicitly asks for fresh content or the fetched source changes rapidly.

```json
{
  "type": "web_fetch_20260309",
  "name": "web_fetch",
  "use_cache": false
}
```